**Sending a message doesn't always reset per-turn limits**

Suppose that a script is still open and the agent reads a new message from you. The limits that were already counting go on counting, because the message extends the current turn and does not begin another. Only a stop, or the moment when no script remains open, brings it to an end. This is how Claude Managed Agents defines a turn with async tools (beta), and it is why one turn may cover multiple messages.